Anthropic's AES case study reports that the energy company's audit expenses were reduced by 99% after it began using Claude on Google Cloud for safety audits. The case study says that this reduction allows AES to allocate resources more effectively. It presents greater investment in renewable energy expansion and innovation as something that the savings potentially enable, not as an outcome already achieved.